**Code review: a team's Claude Code setup snippets**

A pull request adds these snippets to an onboarding guide for several environments:

```bash
# Amazon Bedrock users, before the setup wizard
export CLAUDE_CODE_AWS_CHAIN_RESOLVE_TIMEOUT_MS=120

# Office network
claude
export HTTPS_PROXY=http://proxy.example.com:8080

# Connectivity check on any OS
curl -I https://api.anthropic.com

# Unattended job behind the Claude apps gateway
claude -p "summarize the changes"
```

**The timeout.** This variable takes milliseconds, so two minutes is `120000`. It also shouldn't be a blanket setting. Raise it only when a credential helper in the AWS profile legitimately needs longer than 60 seconds to prompt. When the Bedrock setup wizard times out, the common causes are a network or proxy that stalls AWS requests, the SSO token refresh included, and a helper waiting on input that nobody can see.

**Missing Bedrock steps.** Add `aws sso login --profile myprofile` so that interactive sign-in is done before the wizard opens. Add `aws sts get-caller-identity` as a same-shell test. If it hangs too, the stall lies outside Claude Code and needs fixing first.

**The proxy.** Swap the two lines, because `HTTPS_PROXY` has to be set before Claude Code launches. Anyone who routes through an LLM gateway or relay should set `ANTHROPIC_BASE_URL` to its address.

**The probe.** Windows PowerShell needs `curl.exe -I https://api.anthropic.com` to avoid the built-in `Invoke-WebRequest` alias. State that the check belongs in the shell that runs Claude Code.

**The unattended job.** Document its failure. When the gateway stops accepting the session, this non-interactive run exits with ``Cloud gateway <url> no longer accepts this session. Start `claude` and sign in again with /login.`` Background sessions and subcommands other than `claude auth` exit the same way. Start `claude` in that environment, run `/login`, and rerun the job.